By-value edits to Claude's tools during a conversation need `inline-tools-2026-09-15`, a beta that also handles by-reference edits and is offered on Microsoft Foundry, Claude Models on Google Cloud (Anthropic managed), Claude Platform on AWS and the Claude API. Vertex AI and Amazon Bedrock are not named for that value. The by-reference beta is `mid-conversation-tool-changes-2026-07-01`. Together they enable mid-conversation tool changes, in beta on the Claude API, Claude Platform on AWS, Bedrock, Vertex AI and Foundry, though the docs rule out Bedrock's InvokeModel API.